A plugin that remains pending after an install, waiting for a manual step, is the behavior of older Claude Code releases. If the install didn't activate the plugin, nothing changed until the user reloaded plugins personally. That applied to every version earlier than v2.1.268, and on those versions the way to finish the activation was to type `/reload-plugins` at the Claude Code prompt.